**Where an agent's shell commands and file operations execute**

Shell commands and file operations from an agent execute inside a sandbox, and for a cloud environment that means one isolated Linux container per session. To restrict this activity in the Claude Managed Agents beta, adjust the environment's networking, trim the tool set, or apply permission policies. The tools governed this way, and running in that sandbox, are `bash` and the file tools.